Delivering the files does not end a lesson differentiation job; the teacher's confirmation does. Work counts as complete only once the teacher says they are satisfied with the plan and all three tier documents. For that reason every message that delivers output, whether the first build or a later revision, asks if the four artifacts are acceptable or need changes. Steps 5c and 6 of Anthropic's `k12-lesson-differentiation` skill state these rules.